The founder of a small analytics company keeps a list of projects that nobody has time to start, and wonders how a large firm describes the same bottleneck. Anthropic's case study of Jane Street, a global trading firm, ends on exactly this point with a quote: "We've always had more ideas than we've had the bandwidth to execute on. Agents like Claude have dramatically improved our velocity, multiplying the impact each person can have." The constraint named is capacity to execute and not a shortage of ideas. The quote credits agents like Claude with two effects, greater velocity and more impact per person. The case study is titled "Frontier intelligence a trading firm can trust."